**Q: `autoModeEnabled` is `true`. Auto mode is missing from Code sessions anyway. Claude Desktop on 3P. Ideas?**

Check the device for a separately deployed Claude Code managed-settings file. If that file sets `disableAutoMode` to `"disable"`, Auto mode (the mode in which a safety classifier reviews Claude's actions and blocks risky ones) is turned off in Code sessions, whatever value `autoModeEnabled` has. Setting `autoModeEnabled` to `true` doesn't override it.

The same behavior is useful on purpose: an administrator who wants Auto mode off in Code sessions can set `disableAutoMode` to `"disable"` in the Claude Code managed-settings file. If you find no such setting, confirm that the session's model supports Auto mode, since the mode requires that.